Developers are often tempted to load everything into the system prompt so that instructions stay apart from the user conversation. For a support chatbot on a Claude model such as Claude Opus 5.6, that layout is not the one that works best. Only the role assignment, known as role prompting, is meant for the system prompt. Most of the remaining prompt content is better written at the opening of the conversation itself, inside the first `User` turn.